Leverage is colored red when Total Debt / EBITDA exceeds 4.0x, when Net Debt / EBITDA exceeds 3.5x, or when Debt / Total Cap exceeds 60%. The same three metrics turn green under 2.5x, 2.0x and 40% respectively. Yellow covers the ranges in between: 2.5x-4.0x, 2.0x-3.5x and 40%-60%. These bands are part of the Credit Metric Threshold Colors table in `references/formatting.md` of the 3-statement-model skill, published in Anthropic's GitHub repository anthropics/financial-services.